Whose spending needs a ceiling? On Claude Models on Google Cloud (Anthropic managed), the answer decides which control to use. For a single team, move the team into a Google Cloud project of its own and limit that project's Anthropic organization. For a single workspace, put a limit on the workspace, keeping in mind that the Default Workspace can't take one. When the ceiling should apply to everyone in the organization, the setting is **Monthly spend limit** in the Claude Console.